# Troubleshooting: Skills code stops compiling on Anthropic Go SDK 1.68.0

Version 1.68.0 (2026-08-27) of the Anthropic Go SDK (anthropic-sdk-go) reshaped the types around the beta Skills service, `client.Beta.Skills`. Code written for an earlier release can fail in the following ways.

**`SkillID`, `Type` or `Version` is no longer found on `BetaSkill`.** Before 1.68.0, `BetaSkill` was a beta Messages type, the container skill reference that carried those three fields. The release renamed it `BetaContainerSkill` and renamed `BetaSkillType` to `BetaContainerSkillType`. Leave `BetaSkillParams` alone, because the request-side type kept its name.

**`BetaSkillNewResponse`, `BetaSkillGetResponse` or `BetaSkillListResponse` is undefined.** All three were replaced by one type, `BetaSkill`, which became the Skill object that `client.Beta.Skills.New()`, `Get()` and `List()` return. The `BetaSkillVersion*Response` types gave way to `BetaSkillVersion` and `BetaDeletedSkillVersion`.

**`DisplayTitle` or `LatestVersion` is missing.** The fields were renamed:

```go
// before 1.68.0
fmt.Println(skill.DisplayTitle, skill.LatestVersion)

// 1.68.0
fmt.Println(skill.DisplayName, skill.LatestVersionID)
```

`BetaSkillNewParams` made the same switch from `DisplayTitle` to `DisplayName`.

**`Version` is missing on a skill version.** That Unix-timestamp field was removed. A `BetaSkillVersion` is addressed by its `ID`, which starts with `skver_`.

**`BetaSkillDeleteResponse` is undefined.** `client.Beta.Skills.Delete()` began returning `BetaDeletedSkill`. Do not stop at the type fix, because the behavior of the call changed in the same release. The method used to refuse while any version of the Skill existed, and 1.68.0 made it delete the Skill along with every version. No compiler error points to that difference, so check whether any code relied on the refusal.